**Viewing Academy enrollments from Go**

Listing is the single operation that Anthropic's Go SDK offers for an organization's Academy enrollments. The request is a GET to /v1/organizations/academy/enrollments, and the result is a page of `anthropic.AcademyEnrollment` values held in the `pagination.PageCursor` type. A Go program reaches it through the organization service, then `Academy`, then `Enrollments`, ending in the call `client.Organization.Academy.Enrollments.List`.

```go
client.Organization.Academy.Enrollments.List(ctx context.Context, query anthropic.OrganizationAcademyEnrollmentListParams) (*pagination.PageCursor[anthropic.AcademyEnrollment], error)
```